If you hold the `developer` or `user` role and can't find the quickstart's agent or session in the console of your self-hosted Claude Managed Agents server, consider how it was made. Those roles see agents and sessions created under their own sign-in. Administrators alone see the ones created with the server API key.